**Describing a request without hand-built JSON**

Sana develops a C# helper for a translation agency's project managers. Her prototype glues strings together to form each request to Claude, and a misplaced quotation mark keeps breaking it. She would rather fill in a typed object.

The Anthropic SDK for C# (NuGet package `Anthropic`, official as of version 10) offers one. A message request is a `MessageCreateParams` object, with properties such as `MaxTokens`, `Messages` and `Model`:

```csharp
using Anthropic;
using Anthropic.Models.Messages;

AnthropicClient client = new();

MessageCreateParams parameters = new()
{
    MaxTokens = 1024,
    Messages = [new UserMessageParam("Hello, Claude")],
    Model = Model.ClaudeOpus5_6,
};

var message = await client.Messages.Create(parameters);
```

Here `MaxTokens` is 1024, `Messages` holds one user message, and `Model` is `Model.ClaudeOpus5_6`. Sana replaces the greeting with her own text and passes the object to `client.Messages.Create`.